**Q: Porting our Managed Agents scripts to Google Cloud (Anthropic managed). How does the request for adding a file to a session change, and where does the workspace ID go?**

The workspace ID becomes part of the URL path, next to your project. Anthropic's example for the beta Add Session Resource call on Google Cloud (Anthropic managed) gets its bearer token from `gcloud`:

```bash
curl https://claude.googleapis.com/v1/projects/$ANTHROPIC_GOOGLE_CLOUD_PROJECT/locations/global/workspaces/$ANTHROPIC_GOOGLE_CLOUD_WORKSPACE_ID/invoke/v1/sessions/$SESSION_ID/resources \
    -H 'Content-Type: application/json' \
    -H 'anthropic-version: 2026-10-21' \
    -H 'anthropic-beta: managed-agents-2026-04-01' \
    -H "Authorization: Bearer $(gcloud auth application-default print-access-token)" \
    -d '{
          "file_id": "file_011CNha8iCJcU1wXNR6q4V8w",
          "type": "file",
          "mount_path": "/uploads/receipt.pdf"
        }'
```

Compared with the api.anthropic.com example, the host, the path prefix ending in `/invoke` and the token differ. The headers `anthropic-version: 2026-10-21` and `anthropic-beta: managed-agents-2026-04-01` carry over unchanged, and so does the JSON body.